Salesforce was listed as "coming soon" in Anthropic's January 26, 2026 announcement of interactive connectors, the tools that open inside a Claude conversation through MCP Apps. Anthropic said it would bring enterprise context to Claude with Agentforce 360, enabling teams to reason, collaborate and act from a single, connected interface.